Secrets held in connection strings can turn up when an AI agent inspects a RavenDB cluster. One Claude marketplace plugin handles this by masking them in its output; its listing states, "Connection-string secrets are masked in the returned JSON." That plugin is RavenDB, the local MCP diagnostics server that offers 21 read-only tools.